Four thousand requests, ten million input tokens and 800,000 output tokens per minute: these figures occur twice in Anthropic's example response from the Claude Rate Limits API organization endpoint. They are written as `requests_per_minute` 4000, `input_tokens_per_minute` 10000000 and `output_tokens_per_minute` 800000. Identical numbers don't make one entry, though. One set belongs to the "Claude Opus 5.5" group and the other to the "Claude Opus 4.x" group, listed as separate entries. The values come from a single sample response and shouldn't be hardcoded as any organization's limits.